Halfway through a long back-and-forth about usage limits in the Claude for Government admin portal, Stefan refreshed his browser to see whether a number had updated. When the page came back, his exchange with Claude was gone.

An Ask Claude conversation lives in the browser tab. Ask Claude is the portal panel where administrators ask about Claude for Government and their deployment, and the tab holds the conversation until the administrator reloads the page or clicks **Start over**. The Claude for Government service doesn't log or keep the questions or answers.

If Stefan wants to keep an answer, he should copy it before he reloads. When he moves to an unrelated topic, **Start over** clears the conversation on purpose, which matters because each question is sent along with the conversation so far.